Mei's verification script opens each file in an exported Artifact archive by the path it had in the Artifact. Most lookups work, but files with unusual names come back as not found.

In a ZIP archive of a version's files from the Compliance API's Download Code Artifact Content endpoint (`multi_file_format=zip`), the index `files.json` has one `files` entry for each included file. An entry has `original_path` (the path in the version), `exported_as` (the path in the archive), `sha256` (lowercase hex), `size_bytes` (before compression) and `mime_type`.

`exported_as` is the top-level folder, then `files/`, then `original_path`. A name that could not be saved or opened safely on every operating system is changed, which is why her lookups miss. Mei should find each file by `exported_as`, not `original_path`, and can then compare the extracted file with its `sha256` and `size_bytes`.